**Coping with repeated and out-of-order Contact Center events**

An event in a Zoom Contact Center integration may show up twice or in an unexpected order, and the integration should handle either case safely. Handlers should be idempotent (safe to run more than once for the same event), subscriptions should be set up early, and polling should not serve as the main approach. The partner-built Zoom plugin for Claude groups these expectations under the heading Event-Driven Contract.